A wind-farm operator's developer is filling in a spreadsheet of addresses for a turbine-maintenance MCP server in Claude Enterprise. The company login server listens internally on port 8443, so she writes the tunnel address with `:8443` on the end and plans to link it from the staff intranet.

Both ideas are wrong for an MCP tunnel. A tunnel hostname has two parts: the name of a route in the tunnel's configuration and the tunnel domain displayed on the tunnel's page in claude.ai. A route named `auth` produces a URL such as:

```
https://auth.abc123.tunnel.anthropic.com
```

That URL carries no port; `8443` appears only in the route's internal target, such as `https://sso.example.corp:8443`. The intranet link would fail too, because a tunnel hostname accepts connections from Claude alone and a browser can't load it.